**Q: Kpler connector in Claude: which tools track ships?**

Two tools in the Kpler MCP connector carry AIS in their names, matching the AIS vessel tracking that its Claude marketplace listing includes in the connector's coverage:

- `kpler_get_ais_historical`
- `kpler_get_ais_latest`

The names differ only in the final word, one marked historical and the other marked latest. Both are read-only, like every operation in the Kpler connector, so neither can modify data in Kpler's systems. A user does not need to write API calls or SQL to reach AIS data, since the connector accepts questions to Claude in plain English.